`anthropic.BetaAgentUpdateParams` is the Go SDK struct that describes an update to a Claude Managed Agents agent (beta). It carries the agent's current version in `Version`, wrapped with `anthropic.Int`, plus the fields to change, such as the system prompt in `System`. The struct is the third argument of `client.Beta.Agents.Update`, after the context and the agent ID. An update that changes the agent creates a new version.

```go
updatedAgent, err := client.Beta.Agents.Update(ctx, agent.ID, anthropic.BetaAgentUpdateParams{
    Version: anthropic.Int(agent.Version),
    System:  anthropic.String("You are a helpful coding agent. Always write tests."),
})
```